The `Paginate` method turns the page returned by a list call in the Anthropic C# SDK into a sequence of all results across all pages. Its return type is `IAsyncEnumerable`, so it is consumed with `await foreach`, and it automatically fetches more pages from the Claude API as they are needed. In this example, `client` is an `AnthropicClient` and `parameters` holds the list request's parameters:

```csharp
using System;

var page = await client.Messages.Batches.List(parameters);
await foreach (var item in page.Paginate())
{
    Console.WriteLine(item);
}
```